**Claude Tag's untagged replies in support and policy channels**

Claude Tag's untagged replies, which Claude posts without an @-mention, suit two common kinds of channel. In a support or feedback channel, Claude answers incoming questions because it reads the channel's knowledge base, and the person asking gets an answer immediately without waiting for someone to tag Claude. In a reference or policy channel, a question such as "what's the onboarding process?" is answered because Claude reads the policy doc.